Back from several months of leave, an advisor is about to meet a business owner whose last review a colleague handled. He worries about raising a topic that was settled then, or asking the client to do something already done. The brief produced by the estate-and-tax-brief skill in Anthropic's Claude for Financial Advisors plugin starts with exactly this history. It opens with what was discussed and actioned since the last meeting, taken from the firm's CRM, the client relationship management system. The CRMs that the skill names are Wealthbox, Redtail and Salesforce. Its stated reason for opening this way is that the meeting then doesn't retread old ground. The estate plan, the tax look-back and the account cross-check make up the rest of the brief.